# Code review: a `messages` array for the Claude Messages API

A teammate submitted this value for the `messages` parameter of a `POST /v1/messages` request:

```json
[
  {"role": "user", "content": "You are a quiz helper. Keep answers short."},
  {"role": "user", "content": "What's the Greek name for Sun? (A) Sol (B) Helios (C) Sun"},
  {"role": "assistant", "content": "The best answer is ("}
]
```

**Structure: fine.** Each entry is an object with `role` and `content`, as every input message must be. A request may hold one `user` message or a mix of `user` and `assistant` messages. The array is far below the cap of 100,000 messages per request, although code that keeps appending history should respect that limit.

**First entry: move it.** The text is meant as a system prompt, and the Messages API provides the top-level `system` parameter for that. As written, it will not even remain a separate turn. Claude models are trained on alternating `user` and `assistant` turns, and the API merges consecutive turns of the same role, so the first two entries become one `user` turn.

**Last entry: confirm model support.** A final `assistant` message is a prefill. The response picks up immediately after `The best answer is (`, which constrains that part of the reply. On a model without prefill support, a request ending in a partial `assistant` response fails with a 400 error. Keep the entry only if the requested model supports prefill, and drop it otherwise.